Retrieving a teacher's math lesson from a link does not finish the preparation for differentiating it. The lesson still has to be grounded in standards, and leaving that out counts as a critical failure whether the lesson arrived by URL or as an upload. In the workflow of the `k12-lesson-differentiation` skill, from Anthropic's k12-teacher-skills repository, the fetch satisfies just Step 1, and `references/math.md` directs Claude onward to Step 2, "Ground in standards".